**Answering a Skeptic: Four Challenges to a Claude API Cost Plan**

A plan produced by `/claude-api cost-optimize` is built so that doubts about Claude API savings have specific answers. Below, a *lever* means one cost-reducing change.

**"That savings number could be a guess."** The shortlist table discloses this. Its `Data source` column labels every figure as measured, drawn from usage logs, or a code estimate. Its `Savings ceiling` column is expressed in the unit tier that the data supports. The `Type` column adds whether the lever is a free win (cheaper with no loss of output quality) or a tradeoff (cost exchanged for intelligence).

**"If the bill drops, you won't know why."** Each lever gets its own diff, so effects attribute to one change. A measured diff reports expected versus measured cost per task, along with whether the pass rate held.

**"Trimming the tool list or the system prompt is harmless, so why the extra reading?"** A plan with any lever that edits history, `system` or `tools` must consult Anthropic's Preserved thinking page. For history edits, that page decides which are valid, and the client-side prune recipes in Anthropic's cost guide and cookbook do not take it into account.

**"I want to check this myself."** Two references help. To query Claude Platform usage and cost reports, start at the Usage and Cost Analytics API docs, whose linked API reference pages give the complete parameter and response schemas. To run a worked example of the workflow from start to finish, use the cookbook "Cost optimization on the Claude API" at `https://platform.claude.com/cookbook/cost-optimization-cost-optimization`.